On Monday morning, after a weekend upgrade, developers at Aisha's insurance firm find that Claude Code requests hang or fail. The log shows `all upstreams failed`, preceded by `ECONNRESET: The socket connection was closed unexpectedly` or `EPROTO: The TLS handshake failed`.

Aisha had upgraded the firm's Claude apps gateway. From v2.1.354 onward, the gateway opens TLS connections with a P-384 key exchange in place of X25519; the key exchange is the step in which two sides of an encrypted connection agree on keys. Requests break when an upstream (a model provider behind the gateway) or a proxy closes or ignores those connections.

To go back to X25519, she adds this to the gateway's environment variables:

```
CLAUDE_GATEWAY_KEY_EXCHANGES=X25519MLKEM768:X25519:P-256:P-384:MLKEM1024
```